**Dividing the work: four owners for a Files API rollout**

On a self-hosted Claude Managed Agents server, the Files API is a preview feature that lets clients give files to an agent and download the files that it writes. It depends on systems that different people often run. This split assumes a Docker Compose deployment whose file store, the place that holds file contents, is a bucket.

**The cloud identity owner** creates a credential meant for the bucket and has it passed to the server. The host's cloud role is the wrong choice on Docker Compose. Code that runs in a session could take that role, and every file would then be within its reach.

**The authorization owner** has work to do only if the deployment uses its own authorization service. That service needs rules for the actions whose names start with `file:`. Examples include `file:get` and `file:attach`.

**The proxy owner** turns buffering off for `POST /v1/files`, the upload route, on any proxy between clients and the server. The same person handles that route's size and time allowances, because uploads can be large and slow.

**The storage owner** backs up and encrypts the store, since a database backup leaves out file contents and the server doesn't encrypt them. This owner also guards against a later mistake. If the team ever switches to another store, existing files remain where they were first written, so the earlier bucket or directory is kept rather than retired.

One rule crosses all four owners: only this deployment gets access to the store. A server that runs on a copy of the database, such as a staging server, can delete the files.